**Our backend is all Rust. Is there a client library for calling Claude, and how mature is it?**

There is one. The Rust SDK (software development kit) for the Claude API was made available in public beta, and it lets developers build with Claude in Rust. Its requests and responses are typed, meaning that what you send to the Claude API and what comes back are represented as Rust types. As for maturity, the release stage announced in Claude's changelog is public beta rather than general availability.